Cloud architect Noor likes service-to-service calls inside AWS to stay on private routes. Her developers' Claude Code sessions reach Claude models through Claude apps gateway, a private HTTPS endpoint on ECS Fargate that forwards model requests to Amazon Bedrock, and she wants that hop off the public path as well.

Two changes do it. She creates a `bedrock-runtime` interface VPC endpoint, and then she points the `base_url` field of the gateway's Bedrock upstream at that endpoint. The upstream is the entry with `provider: bedrock` under `upstreams` in `gateway.yaml`.

Noor can't remove outbound internet access altogether afterward. The identity provider (IdP) that signs developers in, such as Okta, still needs internet egress. This setup comes from Anthropic's worked AWS example, which is meant for customer-managed infrastructure and is not a supported production deployment.